Mei administers messaging for a logistics company. Curious about how much of the staff's routine output is now delegated to Claude, she wants to tell which emails, chat posts, file edits and meeting changes came from the assistant.

Only one of those four carries a marker. When Claude sends an email through the write tools of its Microsoft 365 connector, the email includes a message header identifying it as agent-initiated. Write tools are the admin-enabled tools that let Claude act in a work or school account. Teams messages, file writes and calendar writes aren't currently tagged. Mei can therefore use the header to recognize email that Claude sent, but she has no equivalent tag for a channel post, an updated SharePoint file or a rescheduled event.